**I've got my first pull request ready for the Anthropic SDK for Rust. Is there paperwork to sign, and will I have to redo it for every PR?**

There is one signature, and you give it once. Anthropic can't accept a contribution to the anthropics/anthropic-sdk-rust repository on GitHub until the contributor has signed the Contributor License Agreement (CLA), which is kept in the repository as `CLA.md`. You don't need to go looking for a form. When you open your first pull request, the CLA bot prompts you with a comment, and replying to that comment is how you sign. The requirement is one-time per contributor, so your later pull requests to the SDK don't call for a second signature.